`ClaudeSDKClient.receive_response()` in the Claude Agent SDK for Python yields four event types:

| Event | Contents |
|---|---|
| `SystemMessage` | Session init metadata |
| `AssistantMessage` | Text blocks or tool-use blocks |
| `UserMessage` | Tool-result blocks |
| `ResultMessage` | `.result`, `.usage`, `.total_cost_usd` |

`ResultMessage` is always the last event. If the events are appended to a list named `messages`, the final answer is therefore `messages[-1].result`.